**Q: New hires get asked about their role the first time they open Claude Desktop, then walked through a setup. Can an admin skip that?**

Yes, with the managed configuration key `disableFeatureDiscovery`. In Claude Desktop v20.10192.0 (2026-12-29), setting it to `true` began to also skip two parts of the first start: the question about a new user's role, and the guided setup that follows that question.

No new key was introduced for this. The release extended what `true` does on the existing `disableFeatureDiscovery` key, so an organization that had already set it to `true` gets the shorter first start on devices that run v20.10192.0.